A site reliability engineer gave her organization's Claude Code telemetry several custom tags through `OTEL_RESOURCE_ATTRIBUTES`, the standard OpenTelemetry variable for resource attributes. Now every one of those tags is repeated as a label on each individual metric data point, and her queries are cluttered with columns she never filters on.

That repetition is Claude Code's default: it attaches the keys from `OTEL_RESOURCE_ATTRIBUTES` to metric datapoint labels. The control for it is a separate environment variable, `OTEL_METRICS_INCLUDE_RESOURCE_ATTRIBUTES`. Left unset, the keys are included. Set to `false`, they are excluded from the datapoint labels, and she does not need to edit `OTEL_RESOURCE_ATTRIBUTES` itself.

```bash
export OTEL_METRICS_INCLUDE_RESOURCE_ATTRIBUTES="false"
claude
```

If she places the value in a settings file instead, a running session keeps its startup telemetry values until Claude Code is relaunched.